Devspace is JPMorganChase's containerized development platform and one of the controlled environments in which Claude Code runs at the firm. According to Anthropic's article of November 9, 2026, these environments sit on JPMorganChase's own infrastructure. The intent of the setup is to prevent agents from getting direct access to employee credentials or internal systems.